**Worked example: choosing a journal with a decision model**

A cell biologist taking the Claude Academy course AI Fluency for Scientists (beta) has a manuscript ready and three candidate journals. She uses the course's decision-model exercise. The course defines a decision model as a table listing the criteria for a choice, the weight of each criterion (how much it counts), and a score for every option.

First she checks that the decision fits. The exercise calls for a real work decision with two to four options, and journal choice is one of its suggested cases, alongside choosing an instrument to buy or a method to use. Three journals is within range.

Next she consults her sharing rules. Early in the course, before giving an AI any of her work, she planned how she would collaborate with it and decided what data she was comfortable sharing. The exercise requires a decision that those rules let her discuss, and this one qualifies.

She then fills in the course's prompt and sends it to Claude in her course chat:

```
I need to decide which journal to submit my manuscript to: Journal A, Journal B or Journal C.

Build a decision model for this choice. Use your own judgment to pick the criteria and give each one a weight. Score every option, show me the table, and recommend one.
```

The prompt leaves the criteria and weights to Claude's judgment but asks to see them. She checks the reply against what the exercise says to expect: three rows, one for each journal; a column for each criterion; a total score; and a recommendation. The choice of journal remains hers.